In production, a garden center's stock-check MCP (Model Context Protocol) server receives a trace identifier with each tool call from Claude. In the developer's sandbox workspace, the same server receives none.

The Claude API sends W3C trace context, a `traceparent` in `params._meta`, when either of two conditions holds. One is that the developer's request carries a `traceparent` header. The other is that an OpenTelemetry destination, the OTLP endpoint and credentials registered with the API, receives that request's spans. Production has a destination covering its workspace, while the sandbox has neither a destination nor the header. Adding the header to sandbox requests fixes this, and so does having an admin cover that workspace with an enabled destination. The behavior applies to servers connected through the Messages API's MCP connector and through the Managed Agents MCP connector.